**Getting a token issued for the intended account**

Consider a company with two accounts on the same authorization server. Every grant that Anthropic signs for its Claude Managed Agents carries an identical issuer, whichever account is meant. For the server to issue a token for the right one, the credential needs to state the account's identifier. Workload authorization grants (beta) provide an optional `wag` credential field for this, `aud_tenant`, an abbreviation of "audience tenant". It is spelled `audTenant` in Java and PHP and `AudTenant` in C# and Go.